`/v1/user_profiles` is the Claude API endpoint for user profiles, which hold metadata about your end customers and contain no prompts or outputs. Anthropic retains the profile data you send according to standard policy until you delete the profile. The feature is not eligible for zero data retention (Legacy ZDR or the beta EFS ZDR), and the user profiles API is not a HIPAA-eligible service. HIPAA-enabled organizations can still use it, provided the profile data includes no protected health information (PHI).